Building an export row that pairs a cloud session's transcript with an email address takes data from two Compliance API endpoints for Claude Enterprise. The remote session list supplies `user.email_address`, `started_by_user`, and `claude_project_id`. The messages endpoint never populates those three and returns `null` for each. `scheduled_task_id` behaves differently, so you can read it from whichever response is convenient and get an identical result. On the messages endpoint, all four fields belong to the `session` envelope, the object embedded next to the paginated `data` array.